**Q: A Managed Agents session only stores its agent's ID, right? So I need another lookup to see the system prompt?**

No, the session carries more than an ID. The object returned by the Claude API's beta Get Session endpoint (`GET /v1/sessions/{session_id}`) embeds the agent's configuration under `agent`. You can read the system prompt from `agent.system` in the same response.

The `agent` object in the example response has `id` (such as `agent_011CZkYpogX7uDKUyvBTophP`), `name`, `description`, `system`, `model`, `tools`, `skills`, `mcp_servers`, `execution_identity`, `multiagent`, `type` and `version`. There, `type` is `"agent"`, `version` is `1`, `multiagent` is `null`, and `execution_identity` is `{"type": "service_account"}`.